A typed config class in a job-application assistant insists that every tool have a label, so the developer is stuck deciding what to call the web-browsing entry. He also worries that new browser actions could show up unannounced and reach a handler that doesn't know them.

Neither problem arises with client toolsets, which are the computer use and browser use tools on the Messages API. The entry takes no `name`, since its dated `type` fixes the names of its member tools:

```json
{ "type": "browser_toolset_20260801" }
```

He should make the field optional in his class and leave it out here. Anthropic defines each member's name, description and input schema, and new members arrive only with a new dated `type`. His handler's list stays valid for as long as he sends this one. The handler is still essential, because his application runs every call.